**Q: Required vs optional fields in an MCP `resources/list` result?**

For the Model Context Protocol 2026-07-28 schema, the result type is `ListResourcesResult`. Four fields are required: `resultType` (string), `ttlMs` (number), `cacheScope` (either `"public"` or `"private"`) and `resources` (an array of `Resource`). Two are optional: `_meta`, a `ResultMetaObject`, and `nextCursor`, a string. Additional keys are permitted as well.

```ts
interface ListResourcesResult {
  _meta?: ResultMetaObject;
  resultType: string;
  nextCursor?: string;
  ttlMs: number;
  cacheScope: "public" | "private";
  resources: Resource[];
  [key: string]: unknown;
}
```

The caching fields `ttlMs` and `cacheScope` carry no `?`, so a server has to include them even if its resource list is short.